**Q: Where do I edit the instructions Claude follows in one particular Slack channel? I can never find the page.**

With Claude Tag, run this in the channel you want to adjust:

```text
@Claude !configure
```

Claude responds in the thread with a link to that channel's Configure page on claude.ai. That page is where you tailor how Claude works in the channel, and editing the channel instructions is one of the things you can do there. The **Configure** link in the footer of any Claude reply opens the very same page, so either route works.

Send `!configure` with no extra words, and note that it isn't available in Slack Connect channels, the ones shared with another company.